The owner of a packaging business notices that staff mostly use AI for drafting messages and condensing reports, and asks where else it might pay off. TAMKO CEO David Humphreys gave his view in an interview with Anthropic: the real value of AI is in improving the processes that run the business, not in office productivity. "If you're using AI mostly to write emails and summarize reports, you're leaving money on the table," he said. He drew that lesson from the production line at TAMKO's Columbus, Kansas, plant. The roofing manufacturer then picked four business levers with the biggest payback: reliability, inventory, R&D and pricing. At the time of the interview, pricing was the one TAMKO was headed to next.